A telemetry pipeline owner renames Claude Code's token fields so that the company's AI observability backend can chart caching. Cache reads appear correctly, but the cache write panel stays blank.

The OpenTelemetry GenAI semantic conventions define separate attributes for cache reads and cache writes, and Claude Code's fields map to them like this:

```text
cache_read_tokens     -> gen_ai.usage.cache_read.input_tokens
cache_creation_tokens -> gen_ai.usage.cache_write.input_tokens
```

The write attribute has had two names. Older versions of the conventions call it `gen_ai.usage.cache_creation.input_tokens`. If his backend follows an older version, it may look for that name and find nothing under `cache_write`. He should check which name the backend expects and map `cache_creation_tokens` to that one. The read mapping to `gen_ai.usage.cache_read.input_tokens` can stay as it is.